Which machines count? A developer for a ferry operator's timetable system is collecting certificate fingerprints and has a messy inventory: two deployments in one cluster, a stopped one, two Linux hosts and an outbound proxy.

After revoking a setup token for a Claude Enterprise MCP tunnel, the audit of its certificate authorities (CAs) covers every install of that tunnel. Stopped installs are included, and installs that share a cluster or host are each printed separately.

- On Helm, use each install's own name and its own cluster context.
- On Docker Compose, use each install's own deployment directory.
- A host added to an existing Compose setup uses the CA of its first host.
- A forward proxy's CA isn't expected in the tunnel's list, so its absence is normal.

An Owner then compares the collected fingerprints with **Certificates** on the tunnel's page in claude.ai.